`diagnostics` is a top-level field of the Claude API response message, a sibling of `usage`. This excerpt shows cache diagnostics explaining a miss:

```json
{
  "usage": {
    "input_tokens": 42,
    "cache_read_input_tokens": 0,
    "cache_creation_input_tokens": 41850,
    "output_tokens": 210
  },
  "diagnostics": {
    "cache_miss_reason": {
      "type": "system_changed",
      "cache_missed_input_tokens": 41850
    }
  }
}
```

The type says the `system` parameter differed from the previous request, and an estimated 41850 input tokens fell after that divergence. The `usage` object confirms that no tokens were read from the cache.